**Which log has the IDs of deleted sessions that still hold storage? Self-hosted Claude Managed Agents on GKE.**

The dispatcher's log. Every 5 minutes it writes lines for sessions that appear to be deleted and still have a volume. This can print them, with the ID after `session_id`:

```bash
kubectl -n cma logs deployment/cma-dispatcher --since=6m \
  | grep "could not check the claim's session" | grep "403 Forbidden"
```

If your session is absent, wait 5 minutes and rerun it. Should it still be absent, query by label:

```bash
kubectl -n cma get sandboxes -l anthropic.com/session-id=<session-id>
```

An empty result means that the volume is gone. A listed sandbox means cleanup continues, starting with confirming that the session is really deleted. Outside GKE, use `sandboxclaims` in place of `sandboxes`.